**Capping web searches within one request**

A developer who wants to bound how often web search runs during a single Claude API request can put a ceiling on the tool itself. The ceiling counts uses of the tool in that API request and must be at least 1. On the web search tool `web_search_20250305` in the beta Messages endpoint, the optional field that holds this ceiling is `max_uses`.

```json
{
  "type": "web_search_20250305",
  "name": "web_search",
  "max_uses": 1
}
```